Suppose an admin wants a terminal listing of Claude Enterprise user IDs with this month's spend beside each limit. With an Enterprise Admin API key exported as `ANTHROPIC_API_KEY`, a short Python loop produces it:

```python
client = anthropic.Anthropic()

rows = client.beta.organization.spend_limits.effective.list(limit=20)

for effective_limit in rows:
    scope = effective_limit.scope
    if scope.type == "user":
        print(
            scope.user_id,
            effective_limit.period_to_date_spend,
            effective_limit.amount or "unlimited",
        )
```

The `or "unlimited"` fallback covers members with no limit. The call behind the listing is the Spend Limits API's `effective.list` method in the SDK's beta namespace.